The knowledge graph evaluation in Anthropic's claude-cookbooks repository lists an entity extraction baseline recorded with `claude-haiku-4-5` and the guide's extraction prompt. Precision was 0.80–0.90, recall was 0.70–0.85, and F1 was 0.75–0.85. According to the evaluation's README, these ranges are indicative, since actual scores vary from run to run due to model non-determinism.